A general counsel's small team reviews contracts, drafts agreements and reads through documents all week, and she wants a tool made by someone who understands legal work. Wordsmith was founded by a lawyer-turned-CTO to provide reliable AI-powered legal technology for in-house legal teams, according to Anthropic's guide "The Founder's Playbook: Building an AI-Native Startup." The company uses Claude in two roles. In the product, Claude is the reasoning engine behind Wordsmith's contract review, agreement drafting and document review capabilities. Inside the company, Wordsmith's engineering team uses Claude Code to build the platform itself and to keep evolving it.